**I scanned a receipt to JPEG and uploaded it to the Claude Files API. It's a document in the everyday sense, so `document` block, right?**

The file format picks the block, whatever the picture shows. A JPEG is an image, so it belongs in an `image` block, the Messages API block for image analysis and visual tasks. The same goes for all four image types: `image/jpeg`, `image/png`, `image/gif` and `image/webp`. The `document` block is for PDFs and plain text.

```json
{
  "type": "image",
  "source": {
    "type": "file",
    "file_id": "file_011CPMxVD3fHLUhvTqtsQA5w"
  }
}
```

Inside `source`, `"type": "file"` is paired with the `file_id` of your upload. Images are supported on all current Claude models.